**Claude Code says `SSH host key has changed` when cloning my plugin marketplace. Same thing as the known_hosts error?**

They are two separate cases with separate hints. A marketplace is a catalog Claude Code installs plugins from. When Claude Code clones one over SSH, the message `SSH host key has changed` means the key of the marketplace's git host is different from before, and it comes with a `ssh-keygen -R <host>` hint. The other message, `SSH host key is not in your known_hosts file`, is for a host you have never connected to, and its hint is `ssh -T git@<host>`. Follow the hint attached to the message you actually received, which in your case is `ssh-keygen -R <host>`.